The menu site for a brewery taproom keeps coming back from Claude Sonnet 5 in a look the owner dislikes. Her nephew, who is building it, has tried "don't use that color" and then "make it clean and minimal." Each time the colors change once and then stay put.

That pattern is expected. On open-ended design briefs, Claude Sonnet 5 might hold to a default visual style, and generic instructions tend to shift it to another fixed palette without producing variety. Two approaches work reliably:

1. **Specify a concrete alternative.** The model follows explicit specs precisely, so the brief can name hex colors, a typeface, corner radius and page structure.
2. **Have the model propose options before building.** It offers several visual directions, the user picks one, and only that one is implemented.

If the owner can describe her look, the first applies. Otherwise, the second gives her the choice.